# The Mobile app restriction setting in Claude Team and Enterprise

Organizations on Claude's Team and Enterprise plans have a setting called Mobile app restriction. It decides whether members can use their work account in Claude Mobile apps and in mobile browsers, meaning browsers on phones and tablets. Owners, Primary Owners, and users in custom roles with Owner access control it. Applying it by role is possible only on Enterprise plans. Claude Desktop and Claude in a computer's browser are never affected.

| Option | Claude for iOS | Claude for Android | Claude for Intune | Mobile browsers |
|---|---|---|---|---|
| No restriction | Works | Works | Works | Works |
| Block unmanaged apps | Blocked | Blocked | Works | Blocked |
| Block all mobile apps | Blocked | Blocked | Blocked | Blocked |

Claude Duet's mobile apps are treated like Claude for iOS and Android, so either block option blocks them.

Browser coverage has gaps. Some mobile browsers can't be detected and therefore aren't blocked, and a few parts of Claude, such as Claude Design, still open in a mobile browser. Restrictions that already exist extend to mobile browsers starting December 9, 2026, without any admin action.

The default is No restriction, with one exception. An organization that enables HIPAA for the first time starting December 2, 2026 begins at Block all mobile apps, which includes detectable mobile browsers. An organization that enabled HIPAA before that date starts at No restriction, and applying the HIPAA configuration later leaves the setting as it is. Owners, Primary Owners, and users in custom roles with Owner access can change the option in HIPAA-ready organizations too, and doing so doesn't change which features the organization's BAA covers.